**`spinnerTipsEnabled` in Claude Code settings**

`spinnerTipsEnabled` controls the one-line tip that Claude Code displays under the spinner while Claude works. Setting it to `false` turns the tips off. To do that for every project on your machine, put it in your user settings file, `~/.claude/settings.json`:

```json
{
  "spinnerTipsEnabled": false
}
```

The tips come back if a higher-precedence level, such as shared project settings, the `--settings` flag, or managed settings, sets the key to `true`.